If the best result of a hillclimb run came from a middle round, the report will not assume so: with no winner named, it takes the final entry of `variants`. Position also decides the baseline, which is the first entry. Naming a winner explicitly is the job of `summary.best_variant` in the hillclimb/v2 state, set to a variant id.

```json
{ "summary": { "best_variant": "v2" } }
```